A graduate student queues a long list of sequences for structure prediction, comes back after lunch, and finds that the process has exited with only part of the list done. The log shows a CUDA error. The guide to Binder Gauntlet, the binder-design skill in anthropics/life-sciences, describes this symptom for the accelerated ESMFold2 build in `fast` mode, which can stop part-way through a long input list with "illegal memory access" or "unspecified launch failure".

The guide says the cause is not documented, only that it has been seen in long-running `fast`-mode processes. The failure is loud: the process exits, and the inputs it had not finished have no output. She re-runs the lost inputs. To avoid a repeat, she can fold fewer inputs per process, or use this setting, which is slower:

```
EF2_GRAPH_CAPTURE=0
```